To get a global installation of the Claude Code command-line interface inside a dev container, a project can use a Dev Container Feature built for that job. Dev Container Features are enabled through a container's `devcontainer.json` file. The one that installs the Claude Code CLI has the id `claude-code`, and it is found under `src/claude-code` in the anthropics/devcontainer-features repository on GitHub.